Request logs from a ski-resort snow-report app show calls to several paths, and the developer wants to tag each path with the data terms that govern it. The app's agent runs on Claude Managed Agents (beta, header `managed-agents-2026-04-01`), and three endpoints are listed under that product's data-handling terms:

- `/v1/agents`
- `/v1/sessions`
- `/v1/environments`

All three get the same tag. They are not eligible for HIPAA, a status that applies to all Managed Agents sub-features. They are not eligible for zero data retention (ZDR), apart from self-hosted Managed Agents under Legacy ZDR. Because the snow-report app uses a cloud sandbox (a `type: cloud` environment) instead of hosting sandboxes itself, the ZDR exception does not reach it, and its session transcripts persist until the developer deletes them.